A mismatch between a tool's declared scope and its schema surfaces at startup in the TypeScript MCP server for Claude Managed Agents (anthropics/claude-quickstarts): such a tool throws as the server comes up. Each tool states its scope when it is registered, and `src/tools.ts` uses that declaration to run the check against `ALLOWED_AGENT_IDS`, the list of agents that callers may reach. The logic of that check is kept together in one file, `src/scope.ts`.